Two to three likely competitors, found through web search, fill the gap when a user requests an SEO (search engine optimization) audit without listing any rivals. This fallback applies only when the audit type needs competitor data, and the user's domain and keyword space guide which sites are picked. The instruction to Claude comes from `/seo-audit`, a skill in the Marketing plugin of Anthropic's anthropics/knowledge-work-plugins repository.